The `pyvar-market-risk` skill, part of the Pyvar Market Risk plugin in the Claude marketplace, covers three kinds of VaR (value at risk) according to its listing: historical, parametric and filtered. The same description adds Expected Shortfall, stress tests, Greeks, P&L (profit and loss) attribution and Basel backtesting, and it names the traffic light approach as one of the backtesting methods.